**Briefing: the Voice Cleaner plugin**

Voice Cleaner is a plugin listed in the Claude marketplace, at claude.com/marketplace/plugins/voice-cleaner. According to its listing, it removes background noise from speech. Background noise here means the unwanted sound recorded along with a speaker's voice.

**What it takes in.** The plugin works on two kinds of file, audio and video. In both cases the file comes from the user's MegaScenes library, the collection of files that the user keeps in MegaScenes.

**What it produces.** After the noise has been removed from the speech, Voice Cleaner saves the cleaned copy back to the same library. The MegaScenes library is therefore both the place the file is drawn from and the place the result is stored.

**How it treats video.** A video file has two parts, the picture that a viewer sees and the sound track that a viewer hears. Voice Cleaner changes only the second of these. The listing puts it this way: "In a video the picture stays exactly the same and only the sound track is replaced."

**Summary of the listing's claims**

- Task: removing background noise from speech.
- Accepted files: audio or video.
- Origin of the file: the user's MegaScenes library.
- Destination of the cleaned copy: that same library.
- Effect on a video's picture: none.
- Effect on a video's sound track: it is replaced.